**We set spend limits on our gateway. When developers hit one in Claude Code, can they see what the cap is and when it resets?**

Yes, if the versions line up. Claude Code 2.1.225 (August 8, 2026) added gateway spend-limit support to its usage warning. From that release, the limit-reached message named three things: the cap, the time it resets, and the message from the operator who runs the gateway.

The requirement people can miss is on the gateway side. This feature needs the gateway to be on 2.1.225, so updating only the developers' Claude Code installs is not enough. If the message lacks those details, check the gateway's version along with `claude --version` on the developer's machine.